Lena, a data engineer, is paging through a long list of search results when the third request fails with status `400` and no explanation in the response. Her script had trimmed the page token before sending it back.

The Glean API reference in the enterprise-search skill (Anthropic's claude-tag-plugins repository) defines `400` as a malformed request and gives two examples: a bad cursor and a missing required field. A cursor is the opaque pagination token from a previous `/rest/api/v1/search` response, and it must be passed back verbatim for the next page.

The silent response is normal. On real Glean, the body of a `400` is usually empty or unstructured, while Glean-compatible backends may return a message in this shape:

```json
{"detail": "..."}
```

Lena's fix is to send the `cursor` value unchanged and to confirm that required fields, such as `event` and `trackingTokens` on `/rest/api/v1/feedback`, are present.